No billed checks, no questions, no full report and no diff: those are the limits on the prompt review that accompanies a latency answer about Claude API prompt text. The developer gets short findings folded into the reply, each giving a location, a pattern and a suggested edit, based on the review's pattern tables and keep list. `/claude-api latency-optimize` obtains them by running `/claude-api prompt-audit` read-only, in cases where the prompt text itself is the lever for shortening the wait.